`claims.sub` and `claims.email`, set together in an Anthropic federation rule, identify one Google service account safely. The first holds the account's full numeric unique ID, and the second holds its readable address. In Workload Identity Federation (WIF), a Google identity token must match both before it is exchanged for a Claude API access token.

```json
"claims": {
  "sub": "104892101234567890123",
  "email": "inference-worker@my-project.iam.gserviceaccount.com"
}
```

The `email` claim appears when the workload requests its token from the metadata server with `format=full`, and a missing `email` is the most common Google Cloud-side cause of a failed exchange.